An attempt to link Microsoft 365 to Claude can stop because the connector has not yet been approved in Microsoft Entra. The fix has two parts in order: a Microsoft Entra administrator gives the approval, and then the user repeats the connection. The Microsoft 365 connector signals this situation with the message "Your Microsoft Entra admin needs to grant consent for Microsoft 365."